**What values does `preferredNotifChannel` take in Claude Code? I want both a banner and a bell in iTerm2.**

Use `"iterm2_with_bell"`, which sends an iTerm2 desktop notification and rings the bell. The setting controls how you're alerted when a task completes or a permission prompt waits, and it accepts seven strings:

* `"auto"`: the default, which depends on the detected terminal
* `"terminal_bell"`: the bell character in any terminal
* `"iterm2"`: an iTerm2 desktop notification
* `"iterm2_with_bell"`: the iTerm2 notification together with the bell
* `"kitty"`: a Kitty desktop notification
* `"ghostty"`: a Ghostty desktop notification
* `"notifications_disabled"`: no notification at all

```json
{
  "preferredNotifChannel": "iterm2_with_bell"
}
```